Denying an agent even the opportunity to do certain things is the purpose of the traditional hard controls that Staff Software Engineer Austin Ray said Ramp applies, in line with the principle of least privilege. In the same Office Hours conversation, Boris Cherny asked whether the approach amounts to going to BigQuery, Datadog or a similar system and issuing the agent a read-only service key. Rahul Sengottuvelu, Ramp's CTO, agreed that this is how the company thinks about agent access.